**"Reset for free" and Claude Code**

The "Reset for free" button, which redeems a limit reset (an occasional offer that restores usage on eligible Claude plans), isn't currently available in Claude Code in the terminal or IDE. The reset has to be used from Claude in a browser, Claude Desktop, or the mobile apps. Claude Code still benefits, since usage limits are shared across the Claude account and the restored usage applies there too.